To find out which runbooks have gone stale, an agent can compare them with recent incidents. The Agent SDK workshop (anthropics/agent-sdk-workshop) maps that check to the `verifier` sub-agent and to two tool categories, `ops` and `knowledge`, that are already part of the workshop's tool library. Among the ten ideas that work with those existing tools, this one is named Runbook auditor.